**Q: How do I create a vault through Google Cloud, the Anthropic-managed option? I can't tell where the workspace ID belongs.**

Put it in the URL path, together with your project. On Google Cloud (Anthropic managed), this request creates a Managed Agents beta vault, which stores credentials that agents use during sessions:

```bash
curl https://claude.googleapis.com/v1/projects/$ANTHROPIC_GOOGLE_CLOUD_PROJECT/locations/global/workspaces/$ANTHROPIC_GOOGLE_CLOUD_WORKSPACE_ID/invoke/v1/vaults \
    -H 'Content-Type: application/json' \
    -H 'anthropic-version: 2026-10-21' \
    -H 'anthropic-beta: managed-agents-2026-04-01' \
    -H "Authorization: Bearer $(gcloud auth application-default print-access-token)" \
    -d '{
          "display_name": "Example vault",
          "metadata": {
            "environment": "production"
          }
        }'
```

The location segment is `global`, and the path ends in `/invoke/v1/vaults`. Authentication is a bearer token printed by `gcloud auth application-default print-access-token`. Unlike the Claude Platform on AWS example, this one sends no `anthropic-workspace-id` header.